**Where a skill version's descriptive text comes from**

Someone uploading a new skill version to the Claude API sends files in the `files[]` form parameter of `POST /v1/skills/{skill_id}/versions`, and one of those files must be SKILL.md. The text that describes the version is pulled out of that SKILL.md file. It then appears in the Create Skill Version response, as the `description` field of the `SkillVersion` object.